"What stops this thing from spending freely while we sleep?" The bookkeeper at a small veterinary-records company puts the question to the developer who wants an automated weekly tech roundup.

The answer is the `budget` block of a Claude Managed Agents deployment. In the Field monitor quickstart, which scans software blogs and writes a weekly brief, the deployment named `Weekly field digest` carries a $5 spending limit:

```yaml
budget:
  type: limit
  max_list_cost:
    currency: USD
    amount: "500"
```

`type` is `limit`, and `max_list_cost` is an object with two fields, `currency` and `amount`. The amount is written as a quoted string, and a Managed Agents budget amount is counted in cents. The bookkeeper should therefore read `"500"` with `currency: USD` as five dollars, not five hundred.